**Adding a connector over SSH, or when no browser appears**

Over SSH, Claude Code may not open a browser while you add a claude.ai connector (an MCP server kept on your claude.ai account). In that case, visit the link shown in the terminal. Check that the account and organization active on claude.ai match the ones Claude Code is logged in with, which appear in the output when the command knows them. A browser normally does open by itself for this command, `claude mcp add --web`, which needs v2.1.330+ on Pro, Max, or Ultra and v2.1.332+ on Team or Enterprise.